**Q: I'm new to Claude Enterprise and mostly do small things like tidying up writing and drafting documents. Which models would the Auto setting give me?**

Auto is the Claude Enterprise model router, and at its launch on December 14, 2026, it split that kind of work between two models. Claude Haiku 5.5 took short, simple tasks such as summarizing an email thread, extracting data, or fixing grammar. Claude Sonnet 5.5 handled everyday work such as drafting documents, updating records across connected apps, and completing finance and accounting tasks. A grammar fix therefore matched Haiku 5.5, while a document draft matched Sonnet 5.5. Anthropic noted that this matching may change over time, including as new models become available.